To replace a plugin version that a content scan blocked, a team whose plugin files live in a repository edits those files there. The new version appears once the marketplace next synchronizes. If waiting is inconvenient, someone who manages the marketplace can begin the synchronization in claude.ai; the Claude Plugins API offers no such ability. This route applies to any plugin in a marketplace synchronized from Git.